`OfDisabled` and `ThinkingConfigParamOfEnabled` both return a 400 error from the Claude API on Claude Opus 5.6, Claude Sonnet 5.6 and Claude Opus 5.5. In the Anthropic Go SDK, the first turns thinking (Claude's internal reasoning) off and fails at every effort level, while the second sets a token budget for it. Thinking is always on for these three models. A request can leave `Thinking` unset or send the adaptive union, which is equivalent.

```go
params := anthropic.MessageNewParams{
    Model:     "claude-opus-5-6",
    MaxTokens: 16000,
    // Thinking unset: thinking is still on
    Messages: []anthropic.MessageParam{
        anthropic.NewUserMessage(anthropic.NewTextBlock("Compare two sorting algorithms.")),
    },
}
```